The owner of a contract machining business is willing to let an assistant prepare quotes, but she wants to know where her estimator gets a say and whether a price could go out unseen.

The `rfq-to-quote` skill in the Claude for Manufacturing plugin sets four approval gates, points where the estimator must act. At Gate 1 the estimator sends the drafted questions to the customer. At Gate 2 the estimator confirms or declines the bid/no-bid, the recommendation on whether to pursue the job. At Gate 3 the estimator confirms the design. At the fourth gate the estimator releases the quote.

Her concern about an unseen price is covered by a rule written into the skill: "Nothing reaches a customer without the estimator releasing it." Questions and quotes are drafted by the skill, and a person sends them.